**Loading instructions only for matching files in Claude Code**

Some instructions matter for just part of a codebase, and loading them all the time uses context. Claude Code lets you split instructions into separate modular files that accompany CLAUDE.md. Add a YAML `paths:` field to a file's frontmatter (the settings block at its top) and it loads on demand only for files that match. These files go in `.claude/rules/` and are known as rules.